**Q: So with Claude in Chrome I decide which websites Claude can touch, and it checks with me before buying something. Have I got that right?**

A: You have, according to Anthropic's August 2025 description of the pilot. Anthropic calls permissions the first line of defense against prompt injection, an attack that hides malicious instructions in web content, emails or documents. Site-level permissions let users grant or revoke Claude's access to specific websites at any time in Settings. Action confirmations mean that Claude asks before high-risk actions like publishing, purchasing or sharing personal data. Users can opt into an experimental "autonomous mode," and Anthropic says that even there Claude maintains certain safeguards for highly sensitive actions.